Before Claude Managed Agents (beta) can notify your server of major state changes, the server needs an HTTPS address on port 443 whose hostname resolves publicly. Decide also which workspace the endpoint is for, since each webhook endpoint is tied to a single one. Registration happens in the Claude Console: choose that workspace with the workspace picker on the Webhooks page, found at `platform.claude.com/settings/webhooks?workspace=default`.